Signing in to the Claude sidebar in Google Docs, Sheets, or Slides takes a Claude account, through SSO (single sign-on) where the organization has it. An API key or a cloud-provider login will not work in this beta extension. Someone who earlier used an API key, Amazon Bedrock, Google Vertex AI, or a gateway to sign in to a Claude add-in therefore sees the notice "Claude for Google Workspace needs a Claude account."